**Hiding the reasoning text in a chat widget**

Tomás builds a shopping assistant whose interface shows only final answers. His code strips Claude's reasoning text out of every response by hand, and he still wants follow-up turns to carry on properly.

The beta Messages API has a `display` field that controls how thinking content appears in the response. Both the `enabled` and the `adaptive` thinking configurations accept it, with the values `summarized`, `omitted`, `updates` or `titles`.

With `summarized`, thinking is returned normally. With `omitted`, the thinking content is redacted, but a signature is returned for multi-turn continuity, which suits Tomás's widget:

```json
{"thinking": {"type": "adaptive", "display": "omitted"}}
```

The default for `display` depends on the model. Setting the value explicitly keeps his request from relying on whichever default his chosen model has.